**Human users already call our MCP server with OAuth access tokens. Do agents from Claude Managed Agents need a separate validation path there?**

They don't. In the workload authorization grant flow (beta, available by request), the grant-specific work happens at your authorization server. Anthropic sends its token endpoint a short-lived JWT that identifies the agent and its organization, and the authorization server verifies that JWT and returns a bearer token whose audience is restricted to the `resource` value. What your MCP server then has to validate is an access token from your own authorization server, and it validates that token the same way it validates any other access token.